# Decision guide: which Claude Academy timestamp answers the question

An Academy Enrollment returned by the Claude API's `GET /v1/organizations/academy/enrollments` tracks one member in one Claude Academy course and can carry four RFC 3339 timestamps. The endpoint is limited to Claude Enterprise organizations, excluding any with HIPAA readiness enabled.

**To learn when someone first enrolled,** read `created_at`. It is also the default sort field, so a request with no sort parameters lists the most recent sign-ups first.

**To learn when someone finished,** read `completed_at`. It is found inside the `status` object when the status type is `completed`, not at the top level of the enrollment. A null value there means that the completion date is not known, so decide whether a course is finished from `status.type` and use the date only when it exists.

**To learn when a badge was awarded,** read `badge_issued_at`. Null means that the member has no badge for the course.

**To find recent activity,** use `updated_at`. It reflects the latest of when Claude Academy recorded the enrollment, the last change to `status` or `badge_issued_at`, and the member's move of the enrollment to this organization. A move or a badge can set it, which makes it a poor substitute for a completion date.

**To sort,** note that `order_by` accepts only `created_at` and `updated_at`. The `order` parameter takes `asc` or `desc` and defaults to `desc`, newest first, and ties on the timestamp are broken by `id`. A ranking by completion date or badge date has to be done in the client after the records are fetched. This request lists the least recently updated enrollments first:

```bash
curl "https://api.anthropic.com/v1/organizations/academy/enrollments?order_by=updated_at&order=asc" \
    -H 'anthropic-version: 2026-10-21' \
    -H "Authorization: Bearer $ANTHROPIC_API_KEY"
```